**How a tool call ends by default (Claude Messages API)**

A tool result that says nothing about state closes its call as `completed`. One that sets `is_error` to true closes it as `failed`. These are the Claude Messages API defaults for a `tool_result` block that has no `status` field. A caller who prefers to write the state out must drop `is_error` from that block, because a single result may carry `is_error` or `status` but not both. With neither field present, this call ends as `completed`:

```json
{"type": "tool_result", "tool_use_id": "toolu_06", "content": "42 rows written"}
```